A team running Claude Code through Amazon Bedrock may find that `opus` or `sonnet` points to a model older than the latest release, or to one the account cannot use yet. Both outcomes are possible because unpinned aliases follow Claude Code's built-in Amazon Bedrock default. Before rolling out to several people, fix the versions explicitly. This practice is called pinning model versions, and it is done with the `ANTHROPIC_DEFAULT_*_MODEL` environment variables.